An infrastructure engineer's company plugin permits one deployment command that a deny rule would block, and its log shows two entries for each such call. Both the permission and the duplicate are expected under Claude Code's sec-default mod. On `tool.check`, sec-default runs the chain once and, when the verdict may have been rewritten, runs it again with the user tier left out, the tier that holds the plugins a person installs. An organization's plugin, in `prepend` or `append`, or a built-in plugin is not in that tier, so it takes part in both runs, and its allow over a deny rule stands. A prepended plugin that loosens the verdict is itself what brings the second run about, so its hooks run twice on such a call.